**Looking up sessions from one exact instant**

Clicking a dot on a usage chart at a music-streaming company should list the sessions created at that moment. The handler sends the same time as start and end, and gets a 400 `invalid_request_error`:

```text
created_at.lt must be strictly after created_at.gte.
```

The Claude Compliance API's local session list (sessions on users' machines) requires the upper bound, `created_at.lt` or `created_at.lte`, to be after the lower bound, `created_at.gte` or `created_at.gt`. Equal values pass for only one pairing, `created_at.gte` with `created_at.lte`, which suits this click:

```text
GET /v1/compliance/apps/sessions/local?created_at.gte=2024-03-01T00:00:00Z&created_at.lte=2024-03-01T00:00:00Z
```

If that pair is reversed so that the end precedes the start, the message reads `created_at.lte must be at or after created_at.gte.` The error always names both parameters. The general fix is to send a later upper bound or to omit one of the two bounds.